**`emojiCompletionEnabled`**

`emojiCompletionEnabled` is the Claude Code setting used to disable emoji shortcode autocomplete, a feature of the prompt input added in version 2.1.217. A shortcode is an emoji's name written between colons. Typing the full shortcode `:heart:` inserts ❤️, while typing only the beginning, such as `:hea`, brings up suggestions.